**Choosing a managed IAM policy for Claude Platform on AWS**

Access to Claude Platform on AWS is controlled with AWS IAM, using actions in the `aws-external-anthropic` namespace. AWS supplies five managed policies, and every one of them applies to `Resource: "*"`. Pick one by asking what the principal (the IAM identity making requests) has to do.

- **It needs everything.** Attach `AnthropicFullAccess`, which grants `aws-external-anthropic:*`.
- **It only reads.** Attach `AnthropicReadOnlyAccess`, which grants `Get*`, `List*`, and `CallWithBearerToken`.
- **It calls models.** Attach `AnthropicInferenceAccess`, the narrowest managed policy that is enough for inference, whether synchronous or batch. Its grants are `Get*`, `List*`, `CreateInference`, `CreateBatchInference`, `CancelBatchInference`, `DeleteBatchInference`, `CountTokens`, and `CallWithBearerToken`.
- **It calls models and works with Claude Managed Agents.** Attach `AnthropicLimitedAccess`. It contains every `AnthropicInferenceAccess` action, adds all Managed Agents actions (agents, sessions, environments, vaults, memory stores, webhooks, and self-hosted environment work), and allows `AssumeConsole` under a condition.
- **It is a self-hosted sandbox worker.** Attach `AnthropicSelfHostedEnvironmentAccess` to the principal that the environment worker authenticates as. No managed policy sufficient for that job is narrower. It grants six actions: `GetEnvironment`, `ProcessEnvironmentWork`, `GetSession`, `UpdateSession`, `GetSkill`, and `CallWithBearerToken`.

One check remains before attaching the read-only, inference, or limited policy. Each of those three carries the `Get*` and `List*` wildcards, so its holder can read every API resource apart from those under Safety Cases. When a principal should see less, replace the managed policy with a custom one that names only the actions it needs.